# Design note: extracting long, multi-line variable values

The Claude Cookbook's synthetic test data recipe is a Python notebook that uses the Claude API with `claude-sonnet-5-5` to invent values for prompt template variables. This note relates the shape of one such value to the code that extracts it.

**The data.** For a customer support chatbot template with `DOCUMENTS` and `QUESTION` variables, Claude's plan (its written description of realistic values) treats `DOCUMENTS` as material that the company or a developer supplies. It would be drawn from a knowledge base, CMS or database and placed in the prompt by retrieval or static config. A believable value is neutral and professional in tone, several hundred words long, organized by headings or as Q&A, and specific about timeframes, fees, conditions and contact info.

**The extraction.** With `variables` holding the template's variable names and `result` holding the response text, each value is located by an XML tag that carries the variable's name:

```python
extracted_variables = {}
for var in variables:
    var_match = re.search(f"<{var}>(.*?)</{var}>", result[result.index("<variables>") :], re.DOTALL)
    if var_match:
        extracted_variables[var] = var_match.group(1).strip()
```

- The slice `result[result.index("<variables>") :]` starts the search at the `<variables>` tag, so earlier text is ignored.
- `re.DOTALL` lets one match span the many lines of a policy document.
- The `if var_match:` check means that a variable with no matching tag is absent from the dictionary.

**Behavior across runs.** The pattern depends on tag names and not on content, so the same loop parsed two generations in the notebook. The second generation reused the planning text and had the first test case as an example. It stayed with the fictional Acme Corporation and the sectioned Q&A layout, but it contained a different policy knowledge base and a different customer question.